Adopting your own encryption key doesn't mean giving up zero data retention across a whole Claude Platform organization. The trade is made per workspace: the one you move to **Standard data retention** (30 days) can take the key, and the rest remain as they were. This is how an organization on legacy zero data retention (Legacy ZDR) can run customer-managed encryption keys (CMEK) in one place and Legacy ZDR everywhere else.